# Design note: displaying External Storage rules from Workspace Policy activities

**Goal.** An internal dashboard shows the External Storage rules that result from each Workspace Policy update. Its input is the `org_workspace_policy_updated` activity from the Claude Compliance API endpoint `GET /v1/compliance/activities`.

**Decision 1: two rows, one per purpose.** The activity has two storage fields, each about Workspaces that retain inference data. `safeguards_storage` says whether such a Workspace must keep its safeguards data in External Storage and which storage it may use. `transcripts_storage` answers the same two questions for copies of the Workspace's transcripts and cases. Merging them would hide which data a rule governs.

**Decision 2: three labels for safeguards data.** The label follows the `type` of `safeguards_storage`:

- `optional`: External Storage is not required for this purpose.
- `required_any`: External Storage is required, and any storage is allowed.
- `required_specific`: the Workspace must use listed External Storage, or storage bound to its user profile.

The transcripts row handles an `Optional`, `RequiredAny` or `RequiredSpecific` object.

**Decision 3: keep list order and caption it accurately.** A `required_specific` safeguards rule can include `external_storage_ids`, an ordered array of tagged IDs. It covers only External Storage that is not bound to a user profile. The dashboard preserves the order and captions the list "Allowed storage, besides storage bound to the Workspace's user profile."

**Decision 4: a separate empty state.** Either field may be null, and each is included only when the organization is enabled for it. An absent or null field renders as "not reported" instead of borrowing the `optional` label.

**Decision 5: label rows as resulting state.** Both fields describe the policy after the update, so the column heading reads "After update."